An issue changed hands twice last week, and a project coordinator can't tell who moved it or whether a teammate's note was rewritten. The comments scenario (scenario 8) in the Canopy `BUILD_PLAN.md` sets requirements for this kind of trail. The file specifies Canopy, a JIRA-like app, in the archived anthropics/riv2025-long-horizon-coding-agent-demo repository.

An issue's Activity tab must log its creation, its status changes and its assignee changes. Comments have three requirements of their own. A new comment, "Starting work on this" in the test, must appear with a timestamp. After its text is edited, an "edited" indicator must show. A comment written with markdown formatting must render correctly. If History is a separate tab, the tester switches to it and confirms that all changes are listed chronologically.